**Which leftovers to remove by hand**

Lena leads a data engineering team. A colleague forwards her the output of a failed Claude Code cleanup from last month, says he has upgraded since, and asks whether he should wipe his whole `~/.claude` folder.

He shouldn't. After `claude purge`, the command that deletes a project's local state, prints `Couldn't delete`, everyone addresses each listed item and reruns it. The extra manual cleanup has two limits. First, it depends on the version that ran the failed purge: it applies when that version was before v2.1.339, so Lena asks what he was running then. Second, it covers only paths that appear in the `Couldn't delete` list and sit inside `~/.claude/projects/`, `~/.claude/tasks/`, `~/.claude/debug/`, or `~/.claude/file-history/`.

Lena also warns him not to delete `~/.claude.json`, `~/.claude/settings.json`, or `~/.claude/plugins/`, which hold his account details, preferences and installed plugins.